**Launching 150 simultaneous Claude requests from one Ruby process**

*For a backfill script I want 150 threads calling Claude at once through a single client. Do the extra ones get rejected?*

They wait in line. Every `Anthropic::Client` in the Anthropic Ruby SDK owns an HTTP connection pool whose default size is 99. Once all of its connections are checked out, additional requests wait until one becomes available. That waiting time counts toward the request timeout, so a queued request has less time left for the call itself, and a timeout raises `Anthropic::Errors::APITimeoutError`. Using a single client is the right instinct: since each instance brings its own pool, the recommendation for most settings is to create the client once per application.